**In his words: Max Junestrand, CEO of Legora, on AI and legal work**

Max Junestrand leads Legora, a legal technology company that builds its platform with Claude. His statements in Anthropic's customer story are grouped here by topic.

*On the profession.* Junestrand expects broad change: "AI is becoming fundamental to how legal work gets done and will reshape how law firms and in-house teams operate."

*On people and machines.* He presents the combination as stronger than either part. "At Legora, we have a strong belief that humans alongside AI will outperform even the very best AI tools alone, and outperform humans without AI." This is stated as a company belief.

*On what lawyers gain.* Legora, he said, reduces the workload attached to some specific tasks, enabling lawyers "to review and research with precision, draft smarter, and collaborate seamlessly." Anthropic's commentary adds that the aim is to remove friction from routine tasks, not to replace judgment, so that lawyers can turn to strategy and client advocacy.

*On Claude's strengths.* The company found Claude "brilliant at instruction following, and at building agents and agentic workflows," according to Junestrand, who added that "Claude's exceptional intelligence is what truly sets it apart for us."

*On range.* "Claude gives us the flexibility to build more diverse solutions faster," he said. Anthropic notes why that counts in legal tech: requirements differ for each practice area and jurisdiction.

*On getting started.* Junestrand credited Legora's familiarity with AI implementation for the fact that it was "up and running with Claude in no time at all."